**A cache report that says nothing about your edits**

During an on-call shift, Dele sees a new kind of cache warning in the logs of his company's document-summary service. He assumes that someone altered the prompt and starts reading through recent commits, but finds nothing.

The warning comes from cache diagnostics in the Claude Messages API, which compare a request with an earlier one to explain a prompt cache miss. The response contains:

```json
{"diagnostics": {"cache_miss_reason": {"type": "previous_message_not_found"}}}
```

The type `previous_message_not_found` means that the API has no stored record of the request that `diagnostics.previous_message_id` references. It does not mean that the current request changed, so it gives Dele no grounds for hunting down a prompt edit. The reason concerns the referenced earlier request only. This type also has no `cache_missed_input_tokens` field, so his log parser should not expect a token estimate with it.